**Exporting to your own collector versus reporting to Anthropic**

Two different data flows share the word "telemetry" in Claude Code. One is the operational telemetry that sessions in a self-hosted environment, a public beta for Team and Enterprise plans, send to Anthropic; controls like `DISABLE_TELEMETRY` cover it. The other is OpenTelemetry export to your own collector. That export is what `CLAUDE_CODE_ENABLE_TELEMETRY` turns on, and the variable has no control over Anthropic's analytics, so it is unrelated to turning off the first flow.